**Design note: preparing an identity provider for Claude Platform OAuth**

*Context.* Our back end authenticates to `auth.claude.com` with a client assertion, a JWT that our identity provider signs. Claude Platform OAuth is in beta, so these requirements can change.

*Who may act as the app.* `auth.claude.com` takes any JWT from the provider that fits the app's subject pattern and claim conditions. Those settings therefore define which tokens can authenticate as the app. We narrow the subject pattern to the production back end, whose `sub` is `workload:prod:claude-integration-backend`.

*Audience.* The provider sets `aud` to a single value, copied from **Expected audience** on the app's **Client authentication** tab, for example `https://auth.claude.com`. The same value serves every endpoint we call, because `aud` is neither the full endpoint URL nor the client ID. A list of several audiences doesn't qualify.

*Other claims.* `iss` is the issuer URL in exactly the form registered through Workload Identity Federation. `iat` records when the provider issued the JWT, and `exp` may fall no later than the issuer's maximum lifetime after it, which defaults to 1 hour. We issue five-minute tokens.

*Signature.* We use `ES256`. The permitted set, shared with Workload Identity Federation, is `RS256`, `RS384`, `RS512`, `ES256`, `ES384`, `ES512`, `PS256`, `PS384` and `PS512`. HMAC signing (`HS256`, `HS384`, `HS512`), `none` and all other algorithms are rejected.

*Keys.* Each assertion's `kid` header names a key in our JWKS (the provider's key set). A key that declares `alg` must declare the algorithm that actually signed the token, so ours says `ES256`. Before a new signing key is added, a check confirms that it has a `kid`, because one key missing it disables the whole set.